**Q: I'm an in-house lawyer and keep getting asked "what did we decide about this last time?" Do I have to build something from scratch in Claude Cowork to answer those?**

No. The Legal plugin for Claude Cowork ships with a skill called `/brief` already built, modeled on how a working legal team uses it. You add the plugin, point it at your sources, and tell Claude to tailor the skill to your team. Once it is set up, `/brief` knows where your past decisions are stored and how your reviews are structured. When you run it, it writes back what was concluded, and every claim carries a citation, so you can trace each statement to the place it came from.